Pega Blueprint is an AI-powered application design tool available to Claude through a connector. Its listing in the Claude marketplace on claude.com makes a claim about speed: teams use Blueprint to move from initial concept to a working application far faster than traditional design approaches allow. This comparison is the listing's own claim about the product.